To give Claude access to Google Cloud APIs from Slack without keeping a service account key in Claude, an admin relies on short-lived identity tokens. Each one identifies the organization and the requesting agent, meaning Claude's identity in a single Slack channel. You create a workload identity pool, its attribute condition determines which of these tokens it accepts, and Claude calls Google Cloud with what the token exchange returns. In Claude Tag, this workload identity federation setup is called a Google Cloud identity connection.